Two sessions that attach the same memory store and run simultaneously on one filesystem can collide in self-hosted Claude Managed Agents (beta), and running both at once calls for isolating them. A stale directory looks the same from the log: when a previous session's worker is killed ahead of teardown, the folder it used remains on disk. In either situation the worker finds the path taken and writes `something already exists at the memory store's path`.